A bike-share operator's support bot runs on the Claude API, and its engineer divides spend by tokens to learn the real per-token price. Her script ends the date range at "right now", whatever time that happens to be, and she isn't sure both reports are current to that moment.

The Usage and Cost Analytics API tells her. `GET /v1/organizations/analytics/cost` and `GET /v1/organizations/analytics/usage` each return their own `data_refreshed_at` value. For a rate calculation, `ending_at` may be no later than whichever value is earlier, and `starting_at` and `ending_at` both fall on UTC midnights.

Suppose `/cost` returns Thursday 06:00 UTC and `/usage` returns Wednesday 21:00 UTC. Wednesday 21:00 is the ceiling, and the last UTC midnight at or before it is Wednesday 00:00. That becomes `ending_at` for both reads, which must share the same range.